Updating the app doesn't help a folder whose most recent connection was made in an older Claude Desktop release without the renamed-folder feature. If that folder is renamed or moved, no question appears and Claude loses access to it. The same outcome applies to anyone on macOS 13 or earlier, Windows, or Linux. Reconnecting the folder to the cloud session at its new location restores access where the renamed-folder prompt isn't offered.